**Q: Which arguments go into starting a Managed Agents session with the Python SDK, and what can I read off the result?**

A minimal Claude Managed Agents session call passes three arguments, assuming the agent and environment were created earlier:

```python
session = client.beta.sessions.create(
    agent={"type": "agent", "id": agent.id, "version": agent.version},
    environment_id=environment.id,
    async_tools={"type": "enabled"},
)
print(session.id, session.status)
```

`agent` identifies the existing agent by ID and version, `environment_id` takes the environment's `env_...` ID, and `async_tools` is set to `{"type": "enabled"}`. The object that comes back has an `id` field and a `status` field. Hold on to `session.id`, since sending events with `client.beta.sessions.events.send` takes it as `session_id`.